# How Claude for Outlook reaches a mailbox

The Claude for Outlook add-in can arrive in three ways: a person installs it from the store, an administrator deploys it from the store, or an administrator uploads its manifest file. Each route is a fallback when the one before it fails.

**Self-install** depends on identity and permission. Outlook add-ins attach to a mailbox rather than to a device, so the Microsoft account signed in to the listing page matters. When "Get it now" has no effect or reloads the same page, the remedy is to sign in there with the account used in Outlook and select the button again. Permission comes from the My Marketplace Apps user role in Exchange Online, which decides whether people may install store add-ins for themselves. Microsoft enables it for everyone by default, but an organization can remove it. A person whose install still does not complete asks the Microsoft 365 administrator for the role or for an organization deployment.

**Store deployment** happens in the Microsoft 365 Admin Center. If the add-in has not appeared for people 72 hours after a store deployment, the administrator moves to the manifest.

**Manifest deployment** is meant for organizations where deploying from the store does not work. An IT administrator downloads the file from `https://pivot.claude.ai/manifest-outlook.xml`, keeps it in a secure location, and uploads it directly. This route is not instant either: up to 72 hours can pass before everyone sees the add-in, and an Outlook restart may be needed.